**`Enterprise managed settings (remote)` in Claude Code's `/status`**

`Enterprise managed settings (remote)` is the name that Claude Code gives to the settings an organization saves in the Enterprise Admin Console. It appears in the **Setting sources** row of the `/status` command's output. An administrator who manages Claude Code from the console can ask one developer to start `claude`, run `/status` inside the session, and confirm that **Setting sources** includes this entry. Console settings reach Claude Code only while the developer is signed in to the organization from Claude Code.